**What the model knows about in a Claude Agent SDK agent**

Whether the model knows about a piece of your code depends on whether that code is in its tool list. Entries in that list are known to the model, which can choose to call them; in the Claude Agent SDK for Python these are tools, such as `mcp__memory__save_memory` in the Agent SDK workshop's guided demo. Callbacks that the SDK runs on lifecycle events are not in the list, and the model has no awareness of them. Those unseen callbacks are called hooks.